**Q: We fixed every history edit we could find, yet our count of lost thinking blocks won't reach zero. What am I miscounting?**

You may be adding two checks together. On Claude models with preserved thinking, such as Claude Opus 5.5, a `thinking` block's `signature` records both the conversation before it and the model that wrote it, and two separate checks report into the same response. The prefix check emits `prefix_binding_mismatch` when earlier content (system prompt, tools or messages) was edited. The model check emits `model_binding_mismatch` when the current model cannot read the block. Split your count by entry type. Only `prefix_binding_mismatch` measures your harness's edits, so that is the number your fixes should bring to zero. Keep the model entries in their own column.